**Sending editor selections to Claude only when you choose to**

Highlighted text in the VS Code editor shows up in the Claude Code prompt box and goes out with your message unless you change a default. Someone who prefers to decide case by case can disable the automatic behavior and then add a selection as an @-mention whenever it is relevant. The switch is `claudeCode.attachSelection`, which is on by default and exists in v2.1.300 and later of the Claude Code VS Code extension.